**`anthropic-user-profile-id` header: invalid values**

The `anthropic-user-profile-id` header carries a customer's user profile ID on Claude API requests in Claude Platform linked billing (beta), the feature that bills requests to a customer's Claude organization. The ID must be well formed and must belong to one of your organization's user profiles. If it fails either test, the response is a 400 `invalid_request_error` with no error code. Correct the request by sending the customer's user profile ID.